An inside sales rep has time for only a handful of calls today. His lead table labels some people Strong, some Good and some Partial, and he needs to know what separates them.

Those labels are the ICP Fit scores from the `/apollo:prospect` skill in the Apollo plugin for Claude Code and Cowork. ICP stands for ideal customer profile, the plain-English description of the buyer he gave the skill. Each lead is checked on four criteria: title, seniority, company size and industry.

- **Strong**: all four criteria match.
- **Good**: 3 of 4 criteria match.
- **Partial**: 2 of 4 criteria match.

A lead with the right title, seniority and industry at a company outside his size range would score Good. A lead matching only title and industry would score Partial.